The foreword of Anthropic's Claude Science product guide sets out the problem that Claude Science, Anthropic's life science application (in beta), is meant to address. It says a biologist's day spans literature, experiment design, data wrangling, analysis, figures, and writing. The tools for that work, however, are spread across PubMed, Jupyter, R, a cluster terminal, scientific data renderers, spreadsheets, and more.